Dispatchers at a bike-share operator want to type "skip the harbor stations" while a slow rebalancing plan is being computed. Async tools on the Claude Messages API allow this, since Claude can answer the user's next message while a call has a `"running"` result. Anthropic's sample Python loop, however, sends only one user message at the start.

Three changes make it conversational:

1. Store the user's text apart from the tool results.
2. Have `add_results`, the function that writes results into `messages`, build every `user` message, with the results first and the text after them.
3. Stop waiting when the user sends a message.

The third change applies in two places. One is a hold, when Claude has called the `wait` tool and the loop leaves that call unanswered. The other is the wait that follows when Claude ends its turn while a call is still running.